**Q: Am I right that Morgan Stanley intended to switch its month-end finance agent to a different Claude model?**

Yes. As of Anthropic's December 18, 2026 article, Morgan Stanley planned to move the agent from Claude Sonnet 4.6, the model it was developed with, to Claude Opus 5.5, which the article called a more powerful model. The move was described as a plan at that date. The agent in question helps controllers, the finance staff who trace mismatched records when the books close each month, investigate breaks, meaning differences between financial records. It was already in production and suggested actions for controllers to review.